Should the plugin use the Anthropic SDK or send raw HTTP to the Claude API? The author of a 3D-printing design assistant is weighing this, and her worry is long calls that die while the connection sits quiet.

The Anthropic SDK has two protections built in. First, it validates that a non-streaming Messages API request is not expected to run past a 10-minute timeout. Second, it sets a socket option for TCP keep-alive.

If she builds a direct API integration instead, she can set TCP socket keep-alive in her own code. Doing so can reduce the impact of idle connection timeouts on some networks, though it is not a guarantee on all of them. For requests that run long, especially beyond 10 minutes, the streaming Messages API or the Message Batches API remains worth considering on either route.